**Q: I've written my virtual mic class for the Zoom Video SDK on Linux. I was going to join first and attach it afterwards in `onSessionJoin`. That's the normal place, isn't it?**

It isn't. The Zoom plugin's Video SDK Linux guide sets the virtual audio mic before joining the session. You assign your `IZoomVideoSDKVirtualAudioMic` implementation, called `MyAudioMic` in the guide, to the `virtualAudioMic` field of `session_context`, the `ZoomVideoSDKSessionContext` object later passed to `joinSession`. Two audio options are set along with it: `connect` is true and `mute` is false.

```cpp
// Set before joining
session_context.virtualAudioMic = new MyAudioMic();
session_context.audioOption.connect = true;
session_context.audioOption.mute = false;
```